**Claude Code can't find the Chrome extension. Checklist?**

When Claude Code fails to detect the Claude in Chrome extension, which gives it browser automation, work through these steps in order:

1. Open `chrome://extensions` and confirm the extension is both installed and enabled.
2. Run `claude --version` to check that Claude Code is up to date.
3. Make sure Chrome itself is running.
4. In Claude Code, run `/chrome` and select "Reconnect extension" to re-establish the connection.
5. If detection still fails, restart both Claude Code and Chrome.

Chrome integration needs version 1.0.36 or later of the extension, so check that number as well.